**Project tag filter gives back all our usage instead of a subset. Why?**

Check the tag key, which is the name of the tag that you're filtering on. In the Usage and Cost Analytics API (beta, header `analytics-usage-cost-2026-08-24`), an empty filter entry on a key that your organization never created matches all usage.

An uncreated key behaves in opposite ways depending on the entry. With an actual value, the filter matches nothing and you get no rows. With an empty entry, it matches everything. So when a project tag filter unexpectedly returns your whole usage, verify that the key is one your organization has created, using the tag's name on the tags page in claude.ai.